**Accepted advisor IDs: `claude-fable-5-2` and `claude-mythos-5-2`**

`claude-fable-5-2` and `claude-mythos-5-2` are the only values the advisor's `model` may take when Claude Fable 5.2 is the executor, the model running the request that uses the advisor tool. The advisor tool is in beta. Naming any other advisor results in a 400 error, so a migration edits the advisor's `model` at the same time as the executor's. Claude Mythos 5.2 is limited to organizations verified through Anthropic's verification programs, such as the Cyber Verification Program.